The example driver of the Browser Toolset Quickstart in anthropics/claude-quickstarts performs no request interception. Its URL policy judges the address the model asks for, not the requests the browser makes on its own. As a result, a redirect, or an image or script on an allowed page, can still reach a host that the policy would refuse. The README says to block those with egress rules.